If launching a subagent ties up the delegating agent until the subagent is done, that lead agent cannot do anything else in the meantime. For a coding agent on Claude Fable 5.1, the place to fix this is the tool that starts subagents: make it come back immediately, without waiting for the delegated task to complete. An immediate return from that tool is the first of the three setup steps for non-blocking delegation.